Multiplying every old token figure by 1.3 gives only a rough guess of what a Claude Haiku 4.5 workload uses on Claude Haiku 5.5, because the increase of approximately 30 percent differs from one text to another. To size output limits and forecast costs reliably, a developer recounts the prompts and reviews both the `max_tokens` settings and the cost estimates. The reason for this work is the newer tokenizer in Claude Haiku 5.5, also used by Claude 4.7 and later models, under which the same text counts as more tokens.